Narrower trigger scenarios, plus a "Do not invoke when..." line in the `description:` field if one is needed, are the cure for a Claude Code plugin agent that fires too frequently. The likely causes are scenarios that are overly generic or that overlap with other agents, and a `description:` that never states when NOT to use the agent. The plugin-dev agent triggering guide (`triggering-examples.md`) files this advice under the debugging heading "Agent triggers too often".